**Least-privilege setup for someone who only needs to attest**

*Need a colleague attesting on the claude.ai Security posture page. Don't want to promote him to Owner. He's currently a User. Steps?*

Use a custom role. On its **Admin permissions** tab, set the **Security posture** row to **Can manage**, then assign the role to a group he belongs to. That setting lets him see the page, attest, and clear attestations, but not turn the page off.

His role type has to change as well. Custom roles give access to this page only when the member's role type on the Members page is **Custom**; for **User**, **Admin**, or another type they give none. The approach also depends on the **Security posture** row being present, and organizations on a HIPAA-ready Enterprise plan don't have it.